**Claude asked my desktop driver for an enormous scroll. Should I quietly trim it with `min()` and carry on?**

Refuse it instead. For the beta computer toolset in the Claude Python and TypeScript SDKs, input that the desktop shouldn't honor gets a `ToolError` (raised in Python, thrown in TypeScript), and the value isn't moved into range. The same rule covers a very large `repeat`, a `wait` lasting several minutes, and a point outside the screenshot, where shifting the point would click somewhere Claude didn't choose.

```python
from anthropic.tools import ToolError

MAX_SCROLL = 30  # your own limit


def check_scroll(scroll_amount: int) -> None:
    if scroll_amount > MAX_SCROLL:
        raise ToolError(f"scroll_amount {scroll_amount} is above {MAX_SCROLL}")
```

Claude reads the error message and can follow up with a corrected call.